`high` is the effort level that Claude Sonnet 5 uses when none is specified, on the Claude API and in Claude Code alike. Effort controls how many tokens the model spends (`output_config.effort` in the Messages API). The `high` default fits complex reasoning, coding and agentic tasks where quality matters more than speed or cost. One step down, `medium` saves cost and is comparable to Claude Sonnet 4.6 running at `high`.